**Q: I'm tidying the workflows in anthropics/claude-agent-sdk-typescript and assumed the runner for the Claude jobs is interchangeable with any other. Is it?**

It is not. Jobs that call Claude in anthropics/claude-agent-sdk-typescript are pinned to one specific runner:

```yaml
runs-on: ubuntu-24.04-firewall
```

This is a GitHub-hosted runner that filters the job's outbound network traffic, and the repository's CLAUDE.md calls it the egress-firewall runner. It is the first of three protections for such jobs, alongside a network allow list and auto permission mode. The instruction in CLAUDE.md is direct: "Do not move a job that calls Claude to another runner." A job that cannot use this runner gets added, with the reason, to the matching exemption table in `.github/scripts/check_workflow_hardening.py`.